**I'm new to MCP. My server has a written procedure and a few reference files that I'd like clients to pick up. Is there a built-in way, or do I need to invent my own file transfer?**

You don't need to invent one. The Model Context Protocol (MCP) Skills extension, `io.modelcontextprotocol/skills`, lets an MCP server expose workflow instructions and supporting files to clients. A client can do three things with it: discover which skills are available, retrieve their metadata, and read their contents.

Reading relies on the existing Resources primitive of MCP, so your procedure and reference files are served through `resources/read`. SDK and host support for the extension is still being implemented, so check that the clients you target support it.